**Is there an API call that shows every connector our Claude Enterprise org has set up, including what each role can do with them?**

For the list itself, call `GET /v1/organizations/connectors`, the List Connectors endpoint of the Claude Connectors API. The API is in beta and limited to Claude Enterprise organizations. Results come back newest first, ordered by when each connector was added, and a connector that has been removed does not appear at all.

The role information is not part of this response. To see what each RBAC Role grants for a connector, use the separate List Connector RBAC Roles endpoint.

```bash
curl https://api.anthropic.com/v1/organizations/connectors \
    -H 'anthropic-version: 2026-10-21' \
    -H 'anthropic-beta: ce-connectors-2026-09-16' \
    -H "Authorization: Bearer $ANTHROPIC_API_KEY"
```